Entity Disambiguation is a part of the `data-context-extractor` example skill, in the `data` plugin of anthropics/knowledge-work-plugins, that shows how one business word can cover several entities. At the fictional ShopCo, "customer" can mean a User, a login account (`CORE.DIM_USERS`, `user_id`); a Customer, a user with at least one purchase (`CORE.DIM_CUSTOMERS`, `customer_id`); or an Account, a billing entity (`CORE.DIM_ACCOUNTS`, `account_id`). It also states the relationships: User to Customer is 1:1, and Account to User is 1:many, joined on `account_id`.